**My agent compacts right after Claude asks for a tool and gets a 400. Separately, I once saw "bound to a different conversation". Related?**

They are two different failures of an on-demand compaction request, the Claude API beta (`compact-2026-09-04`) call that asks Claude to summarize the history.

The first comes from timing. When the final `assistant` turn ends in a tool call that has no result yet, the API rejects the request with a 400. Send that turn's tool results, and compact afterward.

The second applies to models with preserved thinking. A 400 whose message says a thinking block is `bound to a different conversation` means a thinking block in the compaction request failed the prefix check. Handle that error in your code first, then compact.